**A forgotten header that looks like a missing endpoint**

An HTTP client that drops the beta header from its project tags calls gets `404` errors back from the Claude Admin API, which can be mistaken for a wrong path or a wrong ID. Project tags are a beta feature, and their endpoints respond only to requests that carry the matching beta header. Inspect what the client actually sends, and confirm that every project tags request includes the beta header `ce-project-tags-2026-10-09`.